# Two cases where the thinking titles header itself is refused

Thinking titles are the beta status lines that Claude streams on the Messages API to say what it is working on as it thinks. Requests turn them on by streaming, setting `thinking.display` to `"titles"`, and sending `thinking-display-titles-2026-12-01`. In two situations that same header leads to a 400 error, and they differ in cause and in certainty.

## The organization is HIPAA-enabled

This case is definite. Thinking titles lack HIPAA eligibility, so a HIPAA-enabled organization gets a 400 error on any request that carries the header. Such an organization omits the header and selects a display value other than `"titles"`.

## An older model on Amazon Bedrock `bedrock-runtime`

This case is only possible. On the `bedrock-runtime` endpoint, four models are in beta for titles with a caveat attached: Claude Opus 4.6, Claude Opus 4.5, Claude Sonnet 4.6, and Claude Haiku 4.5. Claude 4.6 and earlier models might reject the header there. When one does, the request should go out without the header and with another display value.

The caveat does not extend to the other fourteen models that have the Messages API beta on `bedrock-runtime`:

| Family | Versions without the caveat |
| --- | --- |
| Claude Opus | 4.7, 4.8, 5, 5.5, 5.6 |
| Claude Sonnet | 5, 5.5, 5.6 |
| Claude Haiku | 5.5 |
| Claude Fable | 5, 5.1, 5.2 |
| Claude Mythos | 5.1, 5.2 |

## Telling them apart

The first case depends on the organization, whereas the second depends on the combination of endpoint and model version. A team moving from Claude Opus 4.6 to Claude Opus 4.7 on `bedrock-runtime` leaves the second case behind, but a model change has no bearing on the first.